A consultancy on Claude's Team plan tried a shared project for asking questions across its chat and documents, then decided after a month to stop using it. Marguerite, the office manager, told everyone to ignore it, but it still sits in each colleague's account and new hires keep asking what it is.

That project is Claude enterprise search, and it stays on users' accounts until someone turns it off. Once it has been set up on a Team or Enterprise plan, an Owner must manually disable the feature organization-wide to remove it from users' accounts. The Owner locates "Ask Your Org" and clicks the "Disable" button. If Marguerite is not an Owner herself, she needs to pass the request to someone who is.